A finance manager at a retail company has two questions for the data team. He wants to know where one column in the monthly revenue report gets its values, and he wants a better handle on what the data warehouse costs. The team looks for one tool that covers both kinds of work.

The Altimate Code plugin in the Claude marketplace is a candidate. It delegates dbt and warehouse work to altimate-code, a specialized command-line (CLI) agent. According to the plugin's listing, that agent has 100+ purpose-built data tools in these areas:

- SQL analysis
- column-level lineage
- dbt build/test/run
- warehouse profiling
- FinOps
- database connectivity

Column-level lineage, the tracing of where an individual column's data comes from, matches the manager's first question. FinOps, the practice of managing cloud spending, matches his second. The tool count and the categories are the listing's own claims.